**Cloud platforms in the default allowlist for Claude Code cloud environments**

The cloud platforms group of the default allowed domains spans several providers. Google Cloud entries include cloud.google.com and `*.googleapis.com`. Microsoft and Azure entries include azure.com, dev.azure.com, `*.microsoftonline.com` and packages.microsoft.com. AWS has `*.amazonaws.com` and `*.api.aws`, Oracle and Java entries include oracle.com and java.com, and `*.r2.cloudflarestorage.com` is listed too. Claude Code cloud sessions reach them under **Limited** access with **Allow package managers** checked. Organizations under the unified HIPAA configuration should check its network rules.